**Anthropic-account users locked out by an empty organization list**

An empty list of allowed organizations in Claude Code's managed settings blocks people rather than admitting everyone. With the configuration below, anyone using an Anthropic account is unable to launch Claude Code or complete a login, and is told to contact their administrator.

```json
{
  "forceLoginOrgUUID": []
}
```

A value that is neither a string nor an array of strings causes the same lockout, except when a `policyHelper` emits the wrong type, which makes that helper's run fail. The on-screen message identifies the responsible key, `forceLoginOrgUUID`.